**Migration checklist: taking mid-conversation system messages from the Claude API to Amazon Bedrock**

An application that adds instructions partway through a conversation does so in the Messages API by appending a `role: "system"` message to `messages` where the instruction takes effect. Only select models accept these mid-conversation system messages, and the model list changes with the platform. Work through these points before moving such an application to Amazon Bedrock.

**1. Record the starting point.** The Claude API and Claude Models on Google Cloud (Anthropic managed) support the feature in both the Messages API and Managed Agents on thirteen models: Claude Fable 5.2, 5.1 and 5; Claude Mythos 5.2, 5.1 and 5; Claude Opus 5.6, 5.5, 5 and 4.8; Claude Sonnet 5.6 and 5.5; and Claude Haiku 5.5.

**2. Compare it with the destination.** Amazon Bedrock offers the feature through the Messages API on nine models: Claude Fable 5.1 and 5; Claude Mythos 5.1 and 5; Claude Opus 5.5, 5 and 4.8; Claude Sonnet 5.5; and Claude Haiku 5.5.

**3. Flag the gap.** Claude Fable 5.2, Claude Mythos 5.2, Claude Opus 5.6 and Claude Sonnet 5.6 are missing from the Amazon Bedrock list. Code that relies on one of them needs a supported model, or it must put its instructions in the top-level `system` field.

**4. Confirm which Bedrock you mean.** Amazon Bedrock (`bedrock-runtime`) is a separate entry with its own model list, and there the feature works through InvokeModel only, not Converse.

**5. Note the data handling status.** Mid-conversation system messages are eligible for HIPAA readiness. They are also eligible for zero data retention, with restrictions that apply to Covered Models.